**I've got a bunch of Claude Code plugins sitting side by side in one directory. Someone told me I can hand over the parent folder rather than each plugin. Is that right?**

That's right, as of Claude Code 2.1.265. The release added support for pointing `--plugin-dir` at a folder of plugins. Every child folder inside it that has a manifest is loaded, so the manifest is what each child needs.

The set of plugins also isn't frozen at launch. When a child folder is added to the parent or removed from it while Claude Code is running, that change gets picked up.